# Troubleshooting: streamed JSON is treated as the structured result (Claude Agent SDK, Python)

**Symptom.** A Python application uses structured output with `include_partial_messages=True`. It builds its typed object by joining the JSON fragments from the stream, and later code relies on that object as if it had been checked.

**Cause.** With partial messages enabled, the Claude Agent SDK delivers structured output through a tool call named `StructuredOutput`. The JSON shows up as that call's `input_json_delta` chunks, which are raw tool input and have not been validated. The validated JSON is placed only in the `structured_output` field of the final `ResultMessage`.

**Fix.** Recognize the `StructuredOutput` call when its `content_block_start` event arrives, show a status for it if the interface needs one, and take the data from the result message. In this function, `options` is a `ClaudeAgentOptions` object already configured for structured output and partial messages:

```python
from claude_agent_sdk import query, ResultMessage
from claude_agent_sdk.types import StreamEvent


async def get_validated(prompt, options):
    result = None
    async for message in query(prompt=prompt, options=options):
        if isinstance(message, StreamEvent):
            event = message.event
            if event.get("type") == "content_block_start":
                block = event.get("content_block", {})
                if (
                    block.get("type") == "tool_use"
                    and block.get("name") == "StructuredOutput"
                ):
                    print("[Preparing structured answer...]", flush=True)
        elif isinstance(message, ResultMessage):
            result = message.structured_output
    return result
```

The function ignores the `partial_json` fragments entirely, so nothing unvalidated leaves it.

**Related check.** A stream can be cut off by an interrupted turn, a dropped connection, or a fallback to a non-streaming request. In that case `content_block_stop` does not arrive for an open tool call. If `message_stop` comes while a tool call's block is still open, that call's input must be treated as incomplete.